# Briefing for the lab: manufacturability flags in a Binder Gauntlet design

The Binder Gauntlet skill, published in the anthropics/life-sciences repository on GitHub, has Claude check each designed miniprotein binder for features that affect ordering, expressing, tagging and measuring it. Four of those checks bear directly on bench work.

**Gene order.** Given a codon-optimised coding sequence, Claude reports three things. The first is GC %, with a target range of 40–60 %. The second is the longest homopolymer, meaning a run of one repeated base, which is flagged when it reaches 8 or more. The third is any direct or inverted repeat of ≥ 12 bp. The skill's developability reference explains that gene synthesis vendors run complexity screens that reject sequences on these features.

**Expression host.** A design with no cysteines, no glycosylation requirement and a mass under 15 kDa is assumed by default to be made in the E. coli cytoplasm. Claude notes anything about the design that argues against this assumption.

**Tag position.** His/Strep tags, Fc, albumin-binding domains and PEG are recommended for whichever terminus is exposed and at least 15–20 Å away from the binding interface. Some designs will have no such terminus, and Claude is instructed to say so, because that result changes the production options and the routes to half-life extension.

**Quantification.** Claude counts tryptophan (W) and tyrosine (Y) residues. A protein that has neither cannot be quantified by A280, the absorbance reading at 280 nm. The reference describes this as common among small helical designs, and such designs are flagged for the lab.